**Specification: retry rules for a transparency log client**

This specification covers a client for the Access Transparency transparency log, a beta set of Compliance API endpoints. Parse every failure as the standard Compliance API JSON error envelope, including failures from the text and binary endpoints.

| Status | Cause | Rule |
| --- | --- | --- |
| `429` | The Compliance API rate limit, shared by these endpoints and applied to each parent organization | Wait as `retry-after` directs |
| `503` | Log temporarily unavailable | Retry with backoff |
| `401` | Invalid, deactivated or expired key | Fix the key |
| `403` | Required scope missing | Use a key with the scope |
| `400` | Request or enablement problem | Correct the cause |
| `404` | Several causes | See below |

For `400`, check these causes: an empty or unavailable `anthropic-version`, a malformed `organization_id` or one omitted with a parent-organization key, an unknown query parameter or an invalid endpoint parameter, and a Compliance API that is not enabled. One more cause is a key covering the whole parent organization when the Compliance API is enabled for your organization but not for the parent.

For `404`, first rule out authentication, because a missing key, or a key that is neither a Compliance Access Key nor a Console Admin API key, gets this status. Next consider timing: an inclusion proof requested for a newly served event returns `404` until a checkpoint covering its position is published, so retry after a short delay. Otherwise a valid key may have no log to read. The response deliberately does not distinguish an out-of-scope organization, a nonexistent one, or one whose log is not yet created. Disenrollment from Access Transparency is not a cause, since that log continues to be served.